**Our firewall is pretty locked down. I allowed claude.ai, api.anthropic.com and platform.claude.com, and I assumed that covers Claude in Chrome. Am I missing anything?**

You are missing two things. Those three endpoints carry the chat traffic for Claude in Chrome, but the extension makes other connections as well. It connects to `wss://bridge.claudeusercontent.com`, which is the same bridge endpoint that Claude Desktop uses, and it connects to standard telemetry services. In a restrictive network environment like yours, allow these connections in addition to the Claude endpoints. For admins of Team and Enterprise organizations, the full picture is therefore the three chat endpoints, the bridge endpoint, and telemetry.